The two rate limit charts on the Claude Console's **Usage** page are separate from that page's token and request charts. Found at platform.claude.com/spending/api-usage, they serve four purposes for a Claude API organization: seeing the headroom available for growth, spotting when usage might be at its peak, working out which rate limits to request, and learning how to improve caching rates. Each chart shows its metrics for a given rate limit, such as the one for a particular model.